**The Observability tab as the exception on the Agents page (Claude Platform on AWS)**

**Observability** is a tab on an agent in the Claude Console that displays the agent's session analytics. On Claude Platform on AWS it bypasses IAM action checks, although the rest of the **Agents** page goes through the AWS gateway, where IAM actions govern access. The Claude Managed Agents pages **Sessions**, **Environments**, **Credential vaults**, **Memory stores**, and **Webhooks** are gateway-routed with no such exception, so IAM actions apply to each of them.